Some organizations don't let Claude Code talk to the model provider directly. They run a proxy in the middle, and developers connect through it with a credential from the organization. Whenever such a credential is active, it takes the place of the developer's own claude.ai login in Claude Code. The proxy in this arrangement is called an LLM gateway, and the credential is the gateway credential.